**How current are Claude usage and cost figures?**

A dashboard of Claude spend lags behind real traffic when it draws on the beta Usage and Cost Analytics API: the usual delay is within 4 hours, and it can reach 24. Even a closed month has no set date on which its numbers become final, because values can change later. To judge how far a given response can be trusted, read its `data_refreshed_at` timestamp. Anything later than it is absent or only partly counted, and older usage might be as well. A `null` timestamp with an empty `data` list means no data was available for any part of the range.